**Q: I started a Code session in Claude Desktop without choosing a folder. Where do its files go, and when do they disappear?**

Claude Desktop v7.37095.0 (2026-11-24) added Code sessions with no folder for third-party (3P) deployments. The app makes a private folder for such a session. The same release added a warning before you delete a session that has no folder, naming the files that would be lost with it.

Timing depends on what deletes the session:

- If you delete it, the app deletes the folder and its files usually a week or more later, even if the retention setting `codeSessionRetentionDays` is shorter.
- If `codeSessionRetentionDays` deletes it, the app usually deletes the folder and files at once.

Copy out anything you want to keep before either happens.